To poll continuously for self-hosted Claude Managed Agents (beta) work from Python, read `ANTHROPIC_ENVIRONMENT_KEY` and `ANTHROPIC_ENVIRONMENT_ID` from the process environment. The key is used twice: as the `auth_token` of `AsyncAnthropic` and as the worker's `environment_key`. The class that does the polling is `EnvironmentWorker` from `anthropic.lib.environments`, and its `run()` method is started as an asyncio task inside an async function.

```python
environment_key = os.environ["ANTHROPIC_ENVIRONMENT_KEY"]
environment_id = os.environ["ANTHROPIC_ENVIRONMENT_ID"]
async with AsyncAnthropic(auth_token=environment_key) as client:
    worker = EnvironmentWorker(
        client,
        environment_id=environment_id,
        environment_key=environment_key,
        workdir="/workspace",
    )
    task = asyncio.create_task(worker.run())
    await task
```